Gabriel, a DevOps contractor working on macOS, restricted Claude's shell commands in Claude Code at the operating-system level. He is surprised when a command gets blocked and Claude then asks to run it again without the restriction.

This is the default behavior of the Claude Code sandbox, the filesystem and network limit on Claude's shell commands that `/sandbox` turns on for macOS, Linux and WSL2. When the sandbox blocks a command, Claude can still ask to retry it outside the sandbox, and that request goes through the normal permission flow.

Gabriel wants a block to be final, so strict sandbox mode fits. He runs `/sandbox` in the session, opens the **Overrides** tab and selects strict sandbox mode, which turns the retry off. The sandbox isn't a security boundary; limiting what Claude Code itself can reach takes a container or virtual machine.